"See your changes in a diff panel in Claude Code" is the title of the Anthropic changelog entry covering the panel that `/diff` toggles in fullscreen mode to show uncommitted changes as Claude edits. The entry carries two classification fields. Its Surface field reads CLI, meaning the command-line interface, and its Department field reads Engineering.